Writing a mock server for her retail company's integration tests, Ingrid needs a realistic success reply for the call that changes a workspace's caps. That call is the Claude API's Set Workspace Rate Limits endpoint, `POST /v1/organizations/workspaces/{workspace_id}/rate_limits/{rate_limit_id}`, which sets or clears overrides for one rate-limit group. An example 200 response, with placeholder values, looks like this:

```json
{
  "group": {
    "id": "id",
    "display_name": "display_name",
    "type": "model_group"
  },
  "limits": [
    {
      "org_limit": 0,
      "source": {
        "type": "workspace"
      },
      "type": "type",
      "value": 0
    }
  ],
  "models": [
    "string"
  ],
  "rate_limit_id": "rate_limit_id",
  "type": "workspace_rate_limit",
  "workspace_id": "workspace_id"
}
```

The top level holds `group`, `limits`, `models`, `rate_limit_id`, `type` and `workspace_id`. The `group` object carries `id`, `display_name` and `type`, and each `limits` item carries `org_limit`, `source`, `type` and `value`. Ingrid can use this as her fixture and assert that the top-level `type` is `"workspace_rate_limit"`.